The Team Chat API is the route for sending a scheduled Zoom Team Chat alert as a user, according to the team-chat skill of the partner-built Zoom plugin for Claude. The flow has three steps in a fixed order. First a cron job, a task that runs on a schedule, triggers. The job then refreshes the user token. Last, it sends a message to a channel.